**How to Recover the Boundaries from Code in the Early Reachability Audit**

Step 2 of the Early Reachability Audit, the second stage of the attack-surface-analysis skill in Anthropic's Claude Security plugin, establishes the lines against which "early" code is later judged. It involves four tasks.

1. **Find the authentication decisions.** Locate the exact place where an unauthenticated peer becomes authenticated. Record one location for each mechanism, in file:line form.

2. **Recover the implemented state machine.** Identify the state variables, the dispatch structure, and the guards that consult state. Write down the states, the transitions, and which handlers run in which states, taking all of it from the code and not from documentation. Expect state to be implicit in many programs, spread over scattered variables instead of one enum. In that case, list the variables and the sites that write them; do not invent a clean automaton.

3. **Record the required ordering for every message type.** This is the earliest state in which the protocol permits the message to be processed. Cite the spec section it comes from, or the declared intent in the code it was reconstructed from, such as state enums, assertions, comments or the handling of the symmetric peer. Never derive it from the dispatch guards under test, because "a missing guard must not erase the requirement it fails to enforce." If no written definition exists and the code declares no intent, mark the message type unconstrained instead of making up a requirement.

4. **Mark zero-interaction inputs.** When the target is client or agent software, record which input paths run with no victim interaction at all, along with the code that receives them.